**Inventory reports and prefix-limited listing in EFS storage**

A customer-held Amazon S3 bucket for Enterprise Frontier Safeguards (EFS) produces daily S3 inventory reports, and the CloudFormation template divides access to them among three parties.

The writer is the `s3.amazonaws.com` service. The bucket policy lets it put reports under `inventory/` and `safeguards-data/inventory/` under three conditions:

```yaml
Condition:
  StringEquals:
    aws:SourceAccount:
      Ref: AWS::AccountId
    s3:x-amz-acl: bucket-owner-full-control
  ArnLike:
    aws:SourceArn: {"Fn::Sub": "${RetentionBucket.Arn}"}
```

The source account must be the bucket's own, the source ARN must be the bucket, and the ACL must be `bucket-owner-full-control`.

The full reader is the maintenance role, which can get any object in those folders. The verify role, used by "Test setup", has a narrower view: `ReadInventoryManifests` opens only files named `manifest.json` and `manifest.checksum`. That statement and verify's `ListInventoryReports` were unused by Anthropic at the time the template was written, as was maintenance's `ListUnfinishedMultipartUploads`, which allows `s3:ListBucketMultipartUploads` on the bucket. Including them early spares the customer a stack update if Anthropic starts to use them.

Object listing follows a similar division, enforced by an `s3:prefix` condition in each role. Every prefix below also appears under `safeguards-data/`:

- Maintenance holds `s3:ListBucket`, without version listing, for `slab/*`, `media/*`, `slab-manifest/*` and `inventory/*`.
- Read holds both `s3:ListBucket` and `s3:ListBucketVersions` for `slab/*`, `media/*` and `slab-manifest/*`, and nothing for `inventory/*`.
- Media-erasure lists versions under `media/*`.
- Verify lists versions under `verify/*`.